`only when the call's tool is a custom tool that the request defines` is a 400 error in the Claude Messages API that limits which calls can be async. One cause is a running result or late result for a tool that isn't a custom tool, such as the wait tool or the bash tool. Calls to those tools can't be async. In `messages`, replace all of that call's results with one final result, and send it once the tool has finished.